Ingrid, a logistics coordinator, asks Claude to clean up a messy shipping spreadsheet. To get more screen space she closes the side panel, and when she looks again the cleanup is only half done.

Closing the panel stopped the task. Claude for Google Workspace, the beta sidebar for Google Docs, Sheets, and Slides on Pro, Max, Ultra, Team, and Enterprise plans, does not keep working once the sidebar or the browser tab is closed. Ingrid needs to keep the sidebar open until Claude finishes. She doesn't have to watch it, though: switching to other browser tabs while Claude works is fine, so she can answer email in another tab as long as the spreadsheet's tab and its sidebar stay open.